Other tool calls in the same response cancel any pause. With async tools on the Claude Messages API, a response that asks for `wait` alongside another tool is answered immediately, together with whatever background calls have already finished, gathered with a timeout of 0. Pausing is reserved for responses that contain nothing except `wait` calls. It ends at the first completed call, or when the shortest applicable time passes: your own maximum, or an integer `timeout_seconds` from a `wait` call's input. Anthropic's Python loop passes that number of seconds to `futures.wait`:

```python
futures.wait(running.values(), timeout=seconds, return_when=futures.FIRST_COMPLETED)
```